A content editor maintains her company's privacy policy page. Past additions read as if a stranger wrote them, and one paragraph listing suppliers goes stale whenever a supplier changes.

The quality standards in the policy-monitor skill of the privacy-legal plugin (GitHub repository anthropics/claude-for-legal) cover both problems for the language it suggests. Drafts should match the voice and style of the existing policy, which means reading the actual policy document before drafting, not just the summary in the plugin's config file, CLAUDE.md. Drafts should also be specific enough to be meaningful but not so specific that routine changes break them. The skill notes that "service providers who assist us in operating our business" ages better than naming every vendor.

She compares each suggested sentence with its neighbors for tone and asks whether an ordinary supplier swap would make it false.